A procurement manager who is not a lawyer has finished a review of an AI tool and wants it marked final today.

The aia-generation skill in the ai-governance-legal plugin (repository anthropics/claude-for-legal) places a gate before that step. Before sign-off, which means marking Status: APPROVED, Claude is told to read `## Who's using this` in `~/.claude/plugins/config/claude-for-legal/ai-governance-legal/CLAUDE.md`. If the role is Non-lawyer, Claude is told to ask whether the user has reviewed the AI impact assessment (AIA) with an attorney.

The reason is that certifying has legal consequences. The certified AIA becomes the record the company relies on if a regulator or affected party asks how the use case was assessed. The skill says not to proceed past the gate without an explicit yes. The manager can still have a DRAFT assessment for attorney review, since drafts do not require the gate and only certification does.